**Getting an organization's developers onto a shared proxy**

For developers across an organization to run Claude Code through a company-operated proxy to the model provider, someone has to deploy that proxy and then get its configuration out to them. Both steps fall to administrators, and together they make up the rollout of an LLM gateway. A developer can see whether the distribution step reached their machine by running `/status` in a Claude Code session, where the `Anthropic base URL` line appears only when a gateway address is set. If that line is missing, the developer can configure Claude Code by hand with a base URL and credential from the gateway team.